**Can I return my screenshot as a base64 string?**

My Python handlers for Claude's computer use tool (`computer_toolset_20260801`, Claude API) all return strings like "clicked at (10, 20)". I figured the screenshot handler could just return the encoded PNG as text too. Is that right?

**Answer:** No. The `screenshot` action is answered with an image block rather than text. The base64 data goes inside that block, and the `content` of the `tool_result` is a list holding it:

```python
def screenshot_content(png_base64):
    return [
        {
            "type": "image",
            "source": {
                "type": "base64",
                "media_type": "image/png",
                "data": png_base64,
            },
        }
    ]
```

`png_base64` is your captured screen as a base64-encoded PNG. Assign the returned list directly to the result's `content`. Your click and typing handlers can keep returning strings.